**What happens when a user's request is vague or missing details? Does a Claude agent handle that differently from a workflow?**

Yes. An agent, where Claude is given basic tools and plans how to use them, can create its own inputs based on the user's query. It can also ask for more input when it needs some. If a user says "put together a summary of last quarter" without saying which product they mean, an agent is able to come back and ask.

A workflow is a predefined series of calls to Claude, and it requires you to know the exact inputs to the flow. That requirement is why workflows generally give a more constrained user experience than agents do.